**Making a single subagent compact sooner**

Suppose a Claude Code subagent named `log-reader` works through long log files and you want automatic compaction to happen earlier for it alone. On Claude Code v2.1.296 and newer, you can give that subagent its own token threshold in the YAML frontmatter of its definition. The number must be at least `100000` and must be a plain integer. The field that carries it is `autoCompactWindow`:

```yaml
---
name: log-reader
description: Reads long log files and reports the errors it finds
autoCompactWindow: 200000
---
```